A team's Claude workspace can be held back by request count, by tokens each minute, or by tokens each day on the models it calls. Counting requests uses `requests_per_minute`, and a daily cap uses `tokens_per_day`. Token throughput per minute has four variants: `tokens_per_minute`, `input_tokens_per_minute`, `input_tokens_per_minute_cache_aware`, and `output_tokens_per_minute`. All six are limiter types that the Rate Limits API's Set Workspace Rate Limits endpoint (unavailable on Claude Platform on AWS) can set when `group.type` is `model_group`.